`scribe` and `rtms` cover different jobs in the routing given by the partner-built Zoom plugin's Scribe troubleshooting guide (anthropics/knowledge-work-plugins). File and storage transcription goes to `scribe`, and live meeting media goes to `rtms`. The guide's entry "Wrong product chosen" lists two symptoms of a bad pick: trying to use Scribe for live in-meeting media, and trying to use RTMS for offline archive transcription.